"Tell me about electric delivery vans," writes Chioma, who handles logistics for a bakery chain. Claude gives a broad overview. What she actually needs is narrower, and it takes several more messages to get there, each one drawing on her plan's allowance.

For research and analysis in the Claude apps, the advice is to state the research question clearly and name the focus areas at the outset. A defined question avoids the clarifying back-and-forth that vague queries invite, so the plan's message allocation goes further. Aim matters also because using tools such as Research or web search is among the factors that affect usage limits.

A sharper opening would be: "Should a bakery with eight vans on short city routes switch to electric? Focus on running costs, charging time overnight and winter range."